Exactly 20 rows in a Claude usage response usually points to the default page size rather than the end of the data. In the beta Usage and Cost Analytics API, a page can be widened to as many as 1,000 rows, and `has_more` tells whether more remain. On the cost endpoint, code shouldn't treat the page size as a hard ceiling, because rows created by a `cost_type` or `token_type` split arrive in addition to it. The parameter that governs all this is `limit`.